Skill management in Claude belongs to each individual member once Skills are enabled for their organization. A member opens their skills and adds or removes skills as the work requires, and can also upload skills of their own. On Enterprise plans, this becomes possible only after an Owner has turned on both code execution and Skills for the organization, since members don't see Skills before then.